Rosa transcribes oral histories with Claude and keeps a noise track playing in a browser tab to stay focused. She would also like a short tone when Claude is done, so she can look away during long turns.

A Claude Code mod, which is a plugin that changes the interface, can supply both through its theme. Passing `sound` to `$.theme.set` adds background sound and short sounds for events:

```javascript
await $.theme.set({ overrideColorScheme: 'dark', sound })
```

Here `sound` is an object describing the audio, and `overrideColorScheme: 'dark'` stands in for the rest of the theme.

Where she works matters. Theme sound plays in the Claude Desktop app's Code tab and requires Claude Code v2.1.329 or later there, so she checks the version first with `/status` in that tab. The terminal, the VS Code extension, and the mobile app play no theme sound.